Sometimes only one directory connector is of interest, and the full list of members' requests isn't needed. Appending that connector's `directory_connector_id` to the base path fetches just the organization's Connector Request for it:

```
GET /v1/organizations/connector_requests/{directory_connector_id}
```

The Claude platform's beta API reference calls this endpoint Get Connector Request, in the singular, as distinct from List Connector Requests.